**Telling the Claude API which file to describe**

To pick out one file when requesting metadata from the Claude API, a caller writes that file's ID into the URL path, directly after `/v1/files/`. The ID is passed as a string. In the beta Get File Metadata endpoint, `GET /v1/files/{file_id}`, this slot is the path parameter called `file_id`, and the endpoint defines no other path parameter alongside it.